# Decision Guide: Retrieve API Key Endpoint or the Claude Console?

Anthropic offers two routes that are easy to confuse when someone asks about an API key. One is the Admin API's Retrieve API Key endpoint, and the other is the API keys page in the Claude Console. The right choice depends on who is asking and what they want.

**"My script has a key ID and needs details about that key."**
Call Retrieve API Key. It is intended for programmatic key management and returns information about a single API key in your organization, found by its ID. The script must authenticate with an Admin API key.

**"I want to see my own API keys."**
Open the API keys page in the Claude Console. That page is where a person views their own keys.

**"I want to create a key for myself."**
Use the same Console page. Retrieve API Key only looks up information about a key that you identify by ID.

**"I lost my key's secret and want the Admin API to give it back."**
Retrieve API Key cannot do this, because it never returns a key's secret value. The closest thing in its example response is `partial_key_hint`, a shortened string such as `sk-ant-api03-R2D...igAA`, in which an ellipsis replaces the middle of the key.

| Need | Route |
|---|---|
| Look up one organization key by ID from code | Retrieve API Key, with an Admin API key |
| View your own keys | API keys page in the Claude Console |
| Create your own key | API keys page in the Claude Console |
| Recover a secret value | Not possible through Retrieve API Key |